**The `Agent` tool at Claude Code's subagent depth limit**

Claude Code withholds `Agent` from a subagent that is at the subagent depth limit. If that subagent's `tools` list contains only `Agent`, the list resolves to no tools, and Claude Code refuses the launch with "Agent would be spawned with zero tools". The message puts the entry in the group that matched no tools in this session. Raise the depth limit, or give the agent at least one other tool.